**Everything you can configure on a desktop toolset**

A desktop agent built on Claude's beta computer toolset class has three things to set at construction: which of its tools are on, who approves or refuses each call, and what extra fields go on its entry in `tools`. The browser toolset class offers the same three among its options. In the Python and TypeScript SDKs, the first is `configs`, the second is the `confirm` callable, and the third is `tool_configs` (TypeScript: `toolConfigs`).